A high school art teacher wants to show her students how an AI model can be steered toward making real artwork. She is looking for a short list of values that such instructions might set down before any drawing begins.

Anthropic's anthropics/skills GitHub repository has an example in its canvas-design skill. A skill is a folder of instructions, scripts and resources that Claude loads for a specialized task. This one has Claude first write a design philosophy and then express it on a canvas. For the philosophy it lists six essential principles:

1. Visual philosophy
2. Minimal text
3. Spatial expression
4. Artistic freedom
5. Pure design
6. Expert craftsmanship

They appear under the heading "ESSENTIAL PRINCIPLES" in `skills/canvas-design/SKILL.md`, and they govern the written philosophy that comes before the poster or artwork.